**What are the clocks I'm racing when requesting Amazon Bedrock ZDR access? I'd like to book the right calendar slot.**

Three limits apply when you request zero data retention (ZDR) access for end customers:

- **AWS CLI session:** it needs at least one hour remaining, so pick a role that permits sessions longer than an hour.
- **Portal link:** the link that carries the application token works for an hour.
- **Verification Portal:** once Anthropic's portal opens, the admin has 10 minutes to sign in to the chosen organization, link the AWS account and accept the terms.

The 10-minute window is the tightest, so start only when the admin who can accept the terms is ready. If those 10 minutes run out, request access in AWS again.